The Claude Agent SDK, a collection of tools for building agents on top of Claude Code, raised OffDeal's internal eval score when the AI-native investment bank adopted it, according to CEO and founder Ori Eldarov. In Anthropic's case study he said: "Just switching to the SDK moved our score on that eval from 25% to 60%. That's a massive climb just from switching a few lines of code." The eval is an internal benchmark scoring the accuracy of OffDeal's agent Archie on complex, multi-part M&A queries over real production data.